"Remember that…" is a phrase you can put in front of a project correction in Claude Code. Claude saves the fact to auto memory and starts every future session knowing it. For a team whose deploys come from `release` and not `main`, the prompt would be:

```
remember that we deploy from the release branch, not main
```

Use it when Claude misses something it should have known about the project.